In one week, the owner of a small bakery chain has three jobs: gather ideas for a holiday menu, record what came out of Tuesday's managers' call, and weigh whether to open a fourth shop. He would like a separate Zoom board for each and wonders whether he must build them all from a generic blank.

Zoom Whiteboard for Claude includes creation tools built for exactly three purposes, and they line up with his list. For the menu ideas there is `create_a_whiteboard_for_brainstorming`. For the managers' call there is `create_a_whiteboard_for_meeting_summary`. For the expansion question there is `create_a_whiteboard_for_strategy_analysis`. Each name states its use, and all three sit alongside the plugin's general `create_a_whiteboard` tool, which has no purpose in its name.